**Who dials and who asks: the two directions of an MCP tunnel**

A telephone call separates two roles that are easy to confuse. One party places the call, and either party may then ask the questions. MCP tunnels on Claude Platform use that separation. The feature is in research preview and is available by requesting access, and Claude Enterprise has MCP tunnels of its own that are documented separately. A tunnel lets MCP requests from Anthropic reach MCP servers in a private network, over a connection that the private network opened itself.

The caller is cloudflared, Cloudflare's open-source tunnel connector, which has no relation to a Managed Agent. From inside your network it dials the tunnel edge, a set of Cloudflare servers at `198.41.192.0/19` (IPv4) and `2606:4700:a0::/44` (IPv6), on port 7844 over both TCP and UDP. The connection then stays open. Your firewall observes egress on that port and nothing else, and no inbound port is opened.

The asker is Anthropic. Its back end hands an MCP request to the edge over outer mTLS. The edge carries the request down the open connection to cloudflared, which passes it to the proxy, Anthropic's routing component, at `localhost:8080`. The proxy reads the hostname and forwards the request to the matching upstream MCP server, meaning the server in your network that does the work. The response goes back through the same components in the opposite order.

"Outbound-only" is therefore a statement about the call and says nothing about the questions. The connection points out of your network, and the requests that ride on it point in.